**Q: So I'm building a Zoom RTMS service and I'd like users to see live results somewhere. Is a UI part of the deal, and how would it get the data?**

A UI is optional in a Zoom Realtime Media Streams (RTMS) architecture, as the `zoom-rtms` skill in the partner-built Zoom plugin describes it. When you want one, it can be a Zoom App SDK app or a web dashboard. Either kind consumes processed stream data from your backend, which is the part that ingests the media. The data travels from backend to frontend over a transport such as WebSocket or SSE, and the skill leaves room for other transports.